**What a server restart does to in-memory MCP webhook subscriptions**

After a restart, a Model Context Protocol (MCP) server that kept its webhook subscriptions only in memory has none left. Recovery comes from the clients: at the next refresh each one subscribes again and supplies its most recently persisted cursor. Whether events go missing depends on the type. Those with a durable upstream continue gap-free, while emit-only types, fed solely by `server.emit()`, cannot recover events from the downtime. SEP-3415 (Events Extension, 2026-10-05) calls this a deliberate trade in its non-normative SDK guidance: a short TTL plus refresh substitutes for durable subscription storage.